**Outbound data through fetches, inbound text through searches**

An agent's web access in Claude Managed Agents (beta) moves information both ways. A fetch can deliver data to the destination site inside the URL, so the set of fetchable sites should hold just those the agent needs. A search brings page text to the agent inside its results, so results should come from sites trusted for accuracy. Neither concern covers the query, which goes to the search provider whatever is listed. The setting that narrows the sites is `allowed_domains`, set once on `web_fetch` and once on `web_search`.